A night-shift team leader picks up a containment plan and has two questions. He wants to know where each count came from, and why nobody's name appears beside the tasks.

Both follow from rules in the `ncr-writeup` skill of Anthropic's Claude for Manufacturing plugin. Every containment entry cites where its quantity came from, such as a row on the `inventory` tab, a shipment record or a row in `production_output`. A derived number carries its provenance because someone will need to go and stand in front of that quantity. As for names, `owner` is a required field with a null value. Containment actions are assigned by a person who knows who is on shift, and the skill does not guess at names. The leader, who knows tonight's crew, can make those assignments.